An operations analyst keeps switching between an AI chat window and a separate dashboard tool. Every follow-up question means copying numbers from one to the other, and he would rather stay in one place.

If he works with ThoughtSpot, its AI analyst Spotter is available as a connector for Claude, listed in Claude's connectors directory. With the connector, users can analyze their data, build and explore dashboards, and take actions without leaving Claude.

The directory listing is separate from Claude Marketplace, where companies spend part of an Anthropic commitment on partner tools. In Anthropic's September 23, 2026 article, Francois Lopitaux, ThoughtSpot's SVP Product Management, described selling there as something the company wanted: "we'd like to sell our agentic products through the marketplace ourselves so our customers can do exactly what we just did." ThoughtSpot had bought Snowflake's inference API that way.